Real-time alerting is not a suitable use for records of Anthropic viewing or preserving Claude Platform content, because as long as 2 business days can separate the action from its arrival on the Compliance API feed. To learn when the access happened, read `accessed_at`; to learn when Anthropic logged it, read `created_at`. This delivery window applies to both Access Transparency event types, `anthropic_access` for views and `cmek_preserve` for preservations.